# Code review: confining Claude Code's file tools

A pull request proposes this Claude Code settings change, described as "Claude can't touch anything outside the repo":

```json
{
  "permissions": {
    "blockReadsOutsideWorkingDirectories": true,
    "blockWritesOutsideWorkingDirectories": true
  }
}
```

**Comment 1: what the keys do.** Both apply to Claude's file tools in every permission mode, `bypassPermissions` included. The first refuses reads outside the working directories (the primary directory plus any added ones), except for files Claude Code itself needs. The second makes `Write`, `Edit`, and `NotebookEdit` refuse writes there, except for some of Claude Code's own files such as plan files.

**Comment 2: the description overstates the result.** The read key doesn't limit which files an MCP server opens. The write key leaves shell commands, MCP tools, and the programs that hooks run unrestricted. If the aim includes limiting where shell commands write, use sandboxing for that part.

**Comment 3: version.** `permissions.blockWritesOutsideWorkingDirectories` requires Claude Code v2.1.314 or later, so please mention that for teammates on older versions.

**Comment 4: the design assets.** Claude regularly reads and edits `../design-assets`, which lies outside the repository, and these keys would make the file tools refuse it. A folder stays reachable under either key once it is added as a working directory. Since the need is permanent, list it in settings instead of relying on `--add-dir` or `/add-dir` each time:

```json
{
  "permissions": {
    "blockReadsOutsideWorkingDirectories": true,
    "blockWritesOutsideWorkingDirectories": true,
    "additionalDirectories": ["../design-assets"]
  }
}
```